**I've been writing code to pick the text out of the events from `messages.create(stream=True)`. That's unavoidable if I want streaming, right?**

You can avoid it. The Claude Python SDK offers `client.messages.stream()` as the alternative to parsing events manually. Its `stream.text_stream` automatically filters out everything except the actual text content, which is usually what you need for displaying responses to users:

```python
with client.messages.stream(
    model=model,
    max_tokens=1000,
    messages=messages
) as stream:
    for text in stream.text_stream:
        print(text, end="")
```

With `client.messages.create(..., stream=True)`, the loop receives every event, including those marking the start and stop of messages and content blocks. With `text_stream`, the loop receives only text.